During a hackathon, a pair building a building-code lookup tool for architects wants an agent running in minutes, with web access and a search over their own documents, and no config file to manage.

Anthropic's `ant` CLI can create a Claude Managed Agents (beta) agent from flags alone. `--name` and `--model` set the basics, and each `--tool` appends one tool:

```sh
ant beta:agents create \
  --name "Research Agent" \
  --model '{id: claude-opus-5-6}' \
  --tool '{type: agent_toolset_20260401, default_config: {permission_policy: {type: auto}}, configs: [{name: web_fetch, enabled: true}, {name: web_search, enabled: true}]}' \
  --tool '{type: custom, name: search_docs, description: Search the docs, input_schema: {type: object, properties: {query: {type: string}}}}'
```

The first entry has the type `agent_toolset_20260401`, with both web tools on because a research agent needs the web; otherwise both are false. The second is a custom tool with a name, a description and an input schema. The `beta:` prefix sends the right `anthropic-beta` header.